Consider a Java app that sends both quick lookups and hard analysis to Claude Opus 5.6 and wants to weigh cost against quality for each kind. The Claude API approach is to keep thinking adaptive, so Claude chooses when and how much to think, and to vary effort per request. On the builder, that is `.thinking(...)` with `ThinkingConfigAdaptive` next to `.outputConfig(...)` with an effort constant.

```java
MessageCreateParams params = MessageCreateParams.builder()
    .model("claude-opus-5-6")
    .maxTokens(16000L)
    .thinking(ThinkingConfigAdaptive.builder().build())
    .outputConfig(OutputConfig.builder().effort(OutputConfig.Effort.HIGH).build())
    .addUserMessage("What is 27 * 453?")
    .build();
```